Permanent deletion of old session reviews and past checks is opt-in for risk detection in self-hosted Claude Managed Agents: by default, everything is kept. The opt-in is a value in `risk_detection.retention_age`. Expect removal to start roughly a minute after the change is applied and to carry on even with the feature switched off. Choosing less than `672h` has one of two outcomes, depending on `risk_detection.serve`. An explicit `serve: true` keeps the server from starting. If `serve` isn't set and the server offers risk detection, `672h` replaces your value and data is deleted anyway.